**Sides are rounded up to 28 before the edge check**

A 1325-pixel side is compared with Claude's edge limit as 1344 pixels, the next multiple of 28. Both sides must pass that rounded comparison, and the number of 28×28 patches, which is the visual token cost, must not exceed the token limit. This rule comes from `resized_size()`, the reference implementation in Anthropic's vision coordinates guide, where `max_edge` and `max_tokens` hold the model's limits. A Python illustration with the values for claude-fable-5:

```python
import math

w, h, max_edge, max_tokens = 1325, 777, 2576, 4784
ok = (
    math.ceil(w / 28) * 28 <= max_edge      # 1344
    and math.ceil(h / 28) * 28 <= max_edge  # 784
    and math.ceil(w / 28) * math.ceil(h / 28) <= max_tokens
)
```